Everything that a mattress retailer's developer measures about the Claude API ticket router comes from inside the help desk. The head of customer care wants to see what shoppers experience: was the problem fixed right away, and were they happy with the process?

Two ticket routing success criteria look at the customer's side. First-contact resolution rate is the percentage of tickets resolved in the first interaction with the customer. Higher rates indicate efficient routing and well-prepared support teams. Industry benchmarks typically run from 70 to 75 percent, and top performers reach 80 percent or higher. Customer satisfaction (CSAT) scores reflect overall happiness with the support process and are often gathered through post-interaction surveys. Aim for 90 percent or higher; top performers often achieve at least 95 percent. The retailer can add a survey after each interaction and track both figures.